Nadia has just taken over the online forum where her software company's customers trade tips and ask for help. The forum runs on Gainsight as a Customer Community, and she already uses Claude for much of her daily writing. She wonders whether she can simply ask Claude how the forum is doing.

The plugin that fits is Gainsight (Customer Communities), listed in the Claude marketplace on claude.com. It is the Gainsight Community MCP, a connector that links a Gainsight Customer Community to Claude. With that connection in place, Nadia can ask for community insights in natural language, meaning ordinary sentences.

The marketplace page carries the line "Ask your AI for the community insights you need" and an "Add to Claude" button, which opens in a new tab. That button is where Nadia would begin.